**How a Claude Code plugin with no manifest loads and gets its name**

An author can build a Claude Code plugin from nothing more than components placed in their default locations, and Claude Code will discover and load them from that standard layout. The name of such a plugin has two possible origins: the marketplace entry that lists it, or the name of its directory when someone loads it using `--plugin-dir`. This works because the plugin manifest, `.claude-plugin/plugin.json`, is an optional file.